Swapping in a faster Claude model seems like the obvious shortcut when the current one is bigger than the work requires. It comes with no guarantee that the task will finish sooner, and the move itself is a migration. The way to decide on the Claude API is to try combinations of model and effort level against the project's eval, varying both in the same sweep. The two levers involved are model selection and effort.